**Q: Checking my understanding of the claude-quickstarts OpenShell demo: a sandbox never holds my org API key or the environment key, just something scoped to its own session?**

That's correct. The demo, which runs Claude Managed Agents sessions in NVIDIA OpenShell sandboxes, separates three credentials. Your org credential, from `ant auth login` or `ANTHROPIC_API_KEY`, runs `ant apply` and creates sessions. The sandbox host does not need it, and `start.sh` drops it from the environment of the poller, the host process that claims work.

The environment key stays on the host, in `.env`, the poller and the first lines of `on-work.sh`. It can claim any session queued to the environment and act as that session's worker. Each sandbox holds only a token issued for its one session.